**How to watch, redirect and stop a long agent run**

These steps apply to a project that uses the example hooks from anthropics/cwc-long-running-agents, an event demo that is not maintained.

**1. Know what the agent records.** Under the repository's agent-maintained handoff, the agent works on one feature per session, keeps a structured `PROGRESS.md` that it re-reads first on each restart, and commits at meaningful checkpoints. The `commit-on-stop.sh` hook catches anything left uncommitted when a session ends. The handoff exists because a fresh session remembers nothing of the last one and because Claude Code's summary of a full context window drops detail.

**2. Open a live view.** Everything the agent does lands on disk, so no dashboard code is needed. Run these commands in a `tmux` grid:

```bash
watch -n 2 'tail -20 PROGRESS.md'
watch -n 5 'git log --oneline -8'
watch -n 5 'find screenshots -name "*.png" | tail -5'
watch -n 2 'wc -l < .claude/.evidence-reads 2>/dev/null'
```

In order, they show the agent's notes, its saved work, what it sees, and its count of evidence reads. That count resets to 0 after each gated write, meaning a write to the results file that requires an evidence read first.

**3. Redirect without restarting.** Put new instructions in `STEER.md` at the project root. The `hooks/steer.sh` hook shows the contents to the agent once and then clears the file.

**4. Stop early if needed.** Run `touch AGENT_STOP`. While that file exists at the project root, `hooks/kill-switch.sh` halts every tool call.

**5. Give the wrapper normal exits.** The README says the loop should end when the contract file (`test-results.json`) has nothing left failing, when a cycle makes no changes, or when a budget is hit.